Floating offshore wind costs, Brent price drivers and LNG supply in Asia are the topics of three sample questions for Claude about Rystad Energy's research. One asks what Rystad has published on floating offshore wind costs this year. Another requests a summary, with sources, of Rystad's view on Brent price drivers for 2027. The third asks which recent reports cover LNG supply in Asia. All three appear as typical questions in the listing for the Ask Analytics connector.